**Q: My bare-bones Freeform agent from the agent-sdk-workshop runs, with one tool category and a tiny prompt. Can I switch on everything else I need in one go?**

The recommended practice is to add one thing at a time. In the Freeform breakout of Anthropic's agent-sdk-workshop, each step after the minimal first run should be a single change to `config.py`: one more tool category, or one sub-agent, or one more paragraph of system prompt. After each addition, run the agent again from the repo root:

```bash
./workshop breakout freeform
```

For example, if you began with `knowledge`, you might add the `verifier` sub-agent, run, then extend the prompt by a paragraph and run once more.